A permanent gap in an organization's general activity history is the cost of one setting being off on Claude Platform: that activity goes unrecorded for the whole period and cannot be recovered afterward. Records of Anthropic personnel viewing your data escape this loss. Anthropic continues to capture those Access Transparency events, though you can't read them until the setting is on again. The setting is the Compliance API, which must be on for anyone to read the events.